**I ran the Python refresh sample, hit a `429`, and it raised an error with no retry. I thought it handled rate limits?**

That part is yours to write. Anthropic's full refresh sample for Linked billing (in the Claude Platform OAuth beta) reports a `429` or a `503` refusal from `auth.claude.com` as an error, and you add the waiting and resending. A `503` refusal has a `retry-after` header and top-level `"type": "error"` in the body.

You also supply the pause on other customers' refreshes after a lost refresh, applied on every replica, and a lock that all replicas share. Finally, `load_tokens()` and `save_tokens()` are stubs that you implement for your own secret store. They are `loadTokens()` and `saveTokens()` in TypeScript, Go, Java and PHP, and `LoadTokens()` and `SaveTokens()` in C#.